A developer at a payroll software company stores Anthropic's records of access to her organization's data, but her script accepts whatever the server returns. She wants proof that nothing was later removed or rewritten.

Claude Platform offers the Access Transparency transparency log (beta, for eligible customers), an append-only signed record read through the Compliance API. Verification runs on her own infrastructure, and everything the API returns is untrusted until it verifies against two things she holds herself.

The first is the origin, the log's fixed identifying string, which she derives from her organization UUID: `axt.anthropic.com/<your organization UUID>`. The second is the checkpoint she saved on her last run. A checkpoint is a signed statement committing to every entry so far through a Merkle tree hash. Keeping it lets her demand proof that the current log still contains everything it covered, unchanged and in the same order.